**I passed my `get_current_datetime` schema to Claude and expected it to run the function and tell me the time. Instead I got a tool use block back. Doesn't Claude run it for me?**

When you describe your own function in the Claude API's `tools` parameter, running that function is your code's responsibility. The tool use block you received is a set of instructions saying which tool to call and what parameters to use.

From there, your application extracts the tool information from the block, including the function name "get_current_datetime" and the dictionary of input parameters, and then executes the actual function. After it runs, you send the tool result back to Claude along with the complete conversation history. Claude's final response, the one that answers the question about the time, arrives after that second request.